When a colleague sends a deck ahead of a meeting, the recipient may need only a few specific answers from it. A question can point at one slide, as in "What data sources are cited on slide 7?", or cover the whole file, as in "Does this deck address regulatory risk?" Either kind can be put to the Claude for PowerPoint add-in, where Claude looks through the presentation's content and replies directly.